When code built on Zoom's Rivet JavaScript package calls an endpoint, the inputs travel together in a single object holding `path`, `query` and `body`. That object is handed to an operation, which is found under a group on the client. The Rivet Reference Map in the Zoom plugin's rivet-sdk skill calls these the endpoint wrappers of `@zoom/rivet` and writes the shape with placeholders for the group and operation names:

```text
client.endpoints.<group>.<operation>({ path, query, body })
```